**How to check where an account stands with Claude Tag**

This procedure assumes that @Claude has been added to the account's channel and that your CRM is connected to that channel.

1. **Go to the account's channel.** Ask there each time you have a question about that account or one of its deals.

2. **Name the information you want.** Recent activity, open items and where the deal stands are typical requests. For example:

   ```
   @Claude where does the renewal deal stand, what is the recent activity, and which items are still open?
   ```

3. **Read the reply in the thread.** Claude Tag posts its answer there, which means your colleagues on the account see the same answer you do.

4. **Note where each part came from.** The reply states which parts come from the CRM record and which come from the channel conversation. Keep that distinction in mind if you plan to repeat a detail to someone else.

5. **Check the last activity in the CRM record before you pass the answer on.** A call from yesterday may not be logged yet, so the record behind the answer may be behind events. If you know of a recent call and the record's last activity is older than that call, the record does not reflect it yet.

Repeat these steps whenever a new question about the account or one of its deals comes up.